When code needs a single answer to whether Anthropic has limited a Claude API user profile, one field gives it. No open enforcement action yields `unrestricted`, an open ban yields `banned`, and an open action of another kind yields `restricted`. An unfamiliar value should be handled the same way as `restricted`. The field is `enforcement_status`, and you receive it as long as your request doesn't carry `user-profiles-2026-09-04` or an older user profiles beta.